RFC1918 private ranges form the default set of upstream addresses that the proxy in an MCP tunnel on Claude Platform (research preview) will dial. There are three of them: `10.0.0.0/8`, `172.16.0.0/12`, and `192.168.0.0/16`. The limit protects against SSRF (server-side request forgery). When an upstream MCP server's hostname resolves outside these ranges under the default configuration, the proxy logs `IP validation failed: <ip> is not a private address`.